**Q: How long will a full pass of my Claude app's eval take? I was going to ballpark it from typical response times.**

Skip the ballpark and measure. Time a real run of the eval from start to finish, then scale that wall-clock measurement to the pass you're planning. If you timed only a small sample of cases, scale up from the sample to the full set. This is the same principle used for estimating the cost of an eval hill-climb loop: dollar figures come from actual `usage` data, and duration comes from an actual end-to-end timing. The measured number is the one to present when you lay out the plan for the loop.